Suppose a tool call is waiting for confirmation in a Claude Managed Agents session with async tools, a beta feature, and the user types "go ahead." Forwarding that text neither approves nor rejects the waiting call. Sending text likewise doesn't itself close a call or end a script, except after some kinds of stop. These limits describe the `user.message` event, which gives the agent something to read and is not a way to allow or deny a call.